# Decision guide: SCIM or JIT provisioning for Claude with OneLogin

Organizations that sign in to Claude through OneLogin also choose a provisioning approach. The plan decides which options are open.

| Claude organization | SSO with OneLogin | SCIM provisioning |
|---|---|---|
| Team plan | Yes | No |
| Enterprise plan | Yes | Yes |
| Console organization with a parent organization | Yes | Only if eligible |

**If you are on a Team plan,** skip the SCIM configuration entirely. JIT (just-in-time) provisioning is the alternative available to you.

**If you are on an Enterprise plan or in an eligible Console organization,** you can have OneLogin create, delete and update Claude users through SCIM. In the Claude app in OneLogin:

1. Open the Provisioning tab and turn on Enable provisioning.
2. Paste in the SCIM Base URL and Bearer Token, both taken from the WorkOS setup flow in your Claude organization's settings.
3. Enable all three actions: Create user, Delete user, and Update user.
4. Under Entitlements, map the email attribute to the same OneLogin field that SAML sign-in uses.
5. Click "Save".

**A second choice applies whichever provisioning route you take:** how people get the Claude app in OneLogin. Assignment happens in the Users tab, and there are two ways to do it. You can assign individual people by hand, or you can use Rules, which assign people automatically according to their role or group. Rules fit the case where access should follow an existing OneLogin role or group.